**Q: Unreconciled bank lines piling up in Arfiti. What does the Claude plugin offer?**

The skill for this is arfiti-bank-statement-lines, part of the Arfiti plugin in the Claude marketplace. It settles the unreconciled statement lines, meaning the ones not yet matched in the books, for one bank account or one card programme. It works through Arfiti's MCP tools, the tools Claude reaches over the Arfiti connector. The plugin's listing names some of the ways it settles a line: confirming a payment-batch line, or posting a bank entry or a payment through submit. Its described scope is a single account or card programme.